**Q: Three integrations to wire up for Claude Managed Agents: an OAuth MCP server, an MCP server with a fixed token, and a vendor SDK that reads an env var. Which vault credential type goes with each?**

Choose by how each service authenticates (vaults are beta, header `managed-agents-2026-04-01`):

- MCP server using OAuth 2.0: `mcp_oauth`.
- MCP server accepting a fixed bearer token: `static_bearer`.
- SDK, CLI or direct API call that authenticates through an environment variable: `environment_variable`. Self-hosted sandboxes don't support this type yet.

A fourth type, `wag`, is an alternative for the OAuth-protected MCP server. It stores no token, and the agent calls the server as itself instead of as a user.